Priya manages a small translation agency's files and has taught herself some Python. She wants to ask questions about documents in ordinary language from her terminal, and she keeps reading about programs that hand tools to Claude without seeing how the pieces connect.

The hands-on project in the Claude Academy course "Claude with Google Cloud's Vertex AI" fits her goal. It is a CLI-based (command-line) chatbot that lets users interact with a collection of documents through natural language. Its purpose is to demonstrate how the two sides of MCP, an open standard, work together: the MCP client, which talks to the user and to Claude, and the MCP server, which provides tools. Priya starts by downloading `cli_project.zip` from the Downloads section of the project setup lesson, extracting it and opening the folder in her code editor.